A warehouse operations manager wants her forty shift leads to ask Claude for help in their Slack channels, but most of them have no Claude seat, and she assumes she must request one for each person. She doesn't need to. With Claude Tag, the work that Claude does in Slack channels and group DMs bills to the organization's usage balance, not to individual seats. Slack users can therefore work with Claude in channels without holding a Claude seat.

What the organization controls instead is the spend limit, a cap it sets on how much of the usage balance Claude Tag can use each month. So the budget conversation she needs to have is about that monthly cap, not about a seat count for the shift leads.